The test plan for a dental scheduling product treats any successful response as permission. Its developer, whose organization has HIPAA readiness enabled, tries the browser use tool on the Claude API, gets no error, and marks it safe for protected health information (PHI).

That conclusion is wrong. The browser use tool is marked "No" for HIPAA, and requests that include it are not blocked. An organization with HIPAA readiness must not send PHI through a "No" feature, and should not count on the API to block one unless the feature's Details entry says otherwise. Some requests do return a `400` error naming the refused features:

```json
{
  "type": "error",
  "error": {
    "type": "invalid_request_error",
    "message": "The requested features are not available for HIPAA-configured organizations: code_execution."
  }
}
```

In that case, remove the named features and retry. The signed Business Associate Agreement determines what is covered.